`skills/general/references/scopes.md` is the OAuth scopes reference inside the Zoom plugin, a partner-built Claude plugin for planning, building and debugging Zoom integrations. The plugin lives under `partner-built/zoom-plugin` in the anthropics/knowledge-work-plugins GitHub repository. The file defines Zoom OAuth scopes as permissions requested during OAuth authorization, and it states that these scopes define what an app can access.